**The `messages` array for a Claude tool loop with thinking**

The `messages` array in a Claude API request that returns a tool result has three parts: the user's question, the assistant message with its `thinking` block ahead of its `tool_use` block, and a user message with a `tool_result` block. The `tool_use_id` repeats the `id` of the call.

```json
{
  "messages": [
    { "role": "user", "content": "What's the weather in Paris?" },
    {
      "role": "assistant",
      "content": [
        {
          "type": "thinking",
          "thinking": "",
          "signature": "EqMBCkYICxIM..."
        },
        {
          "type": "tool_use",
          "id": "toolu_01CswdEQBMshySk6Y9DFKrfq",
          "name": "get_weather",
          "input": { "location": "Paris" }
        }
      ]
    },
    {
      "role": "user",
      "content": [
        {
          "type": "tool_result",
          "tool_use_id": "toolu_01CswdEQBMshySk6Y9DFKrfq",
          "content": "20°C, sunny"
        }
      ]
    }
  ]
}
```